**Worked example: following two sessions through Anthropic's beta API**

A developer creates two sessions with Create Session (`POST /anthropic/v1/sessions`), each with `initial_events`. Session A has an `s3_mount` resource. Session B has no S3 resource and no S3 skills folder.

For session B, the developer prepares for a request that can wait for the sandbox and fail if the sandbox does not start. Later Send Events requests to a session of this kind can wait and fail in the same way.

Session A calls for watching events, so the developer opens Stream Events and can also read them with List Events:

```
GET /anthropic/v1/sessions/{session_id}/events/stream
GET /anthropic/v1/sessions/{session_id}/events
```

In a session with an `s3_mount` or `s3_object` resource, `session.error` events report a mount or copy that failed, or a `working_directory` that cannot be created. Other causes are possible, so the handler does not assume that every such error is a mount failure. The same handler looks for built-in tool results under two event types, `user.tool_result` and `agent.tool_result`, because a result can arrive as either.

To inspect the session's threads, the developer calls List Session Threads and then Get Session Thread:

```
GET /anthropic/v1/sessions/{session_id}/threads
GET /anthropic/v1/sessions/{session_id}/threads/{thread_id}
```

List Sessions (`GET /anthropic/v1/sessions`) lists sessions. On `/anthropic/v1/sessions/{session_id}`, `GET` reads one, `POST` updates it and `DELETE` deletes it. When the work is over, the developer can choose that deletion or call Archive Session at `POST /anthropic/v1/sessions/{session_id}/archive`.